**Which request setting makes Claude Haiku 5.5 both cheaper and quicker?**

Effort. It's the main control for speed and cost on Claude Haiku 5.5, and you set it inside `output_config` in a Messages API request. The `low` level is the cheapest and the fastest. With the Python SDK:

```python
import anthropic

client = anthropic.Anthropic()

message = client.messages.create(
    model="claude-haiku-5-5",
    max_tokens=1024,
    output_config={"effort": "low"},
    messages=[
        {"role": "user", "content": "Describe this bug report in 1 sentence: [report text]"}
    ],
)
```

Note the value of `max_tokens`, the hard cap on generated length. It's 1024 even though the prompt asks for a single sentence. Leave room there for the model's thinking instead of sizing the limit to the visible answer alone, and do so at `low` effort too.